**Timeline: `claude-lock.json` in the CopilotKit finance assistant quickstart**

The finance assistant in anthropics/claude-quickstarts ties its server to a Claude Managed Agent through a lockfile, `claude-lock.json`.

**Before the file exists.** The developer installs Node 22 or newer and the `ant` CLI 2.0 or later (`brew install anthropics/tap/ant`), the tool that provisions the agent. Credentials with the Managed Agents beta come from an exported `ANTHROPIC_API_KEY` or an `ant auth login` profile, and both the SDK and the CLI discover them unaided.

**Provisioning.** After `npm install`, the one-time `ant apply agents environments` creates the environment and the agent. It writes their IDs and the agent's version to the lockfile.

**Development.** `npm run dev` brings up the runtime on 8787 and the web app on 5173. The server reads the lockfile at boot, and every session refers to the existing agent by ID. `npm run typecheck` covers both workspaces.

**A change of definition.** The developer edits the file and runs a bare `ant apply`, which reconciles all files the lockfile tracks and publishes a new version of the same agent. A server restart follows, because sessions are pinned to the lockfile's version.

**Version control.** The quickstarts repository ignores the file because each reader creates separate resources. The README says to commit it in one's own project.

**Production.** `npm run build` outputs to `web/dist`, and `npm start` serves API and frontend on one port. On a platform without a persistent disk, `ANTHROPIC_ENVIRONMENT_ID`, `ANTHROPIC_AGENT_ID` and the integer `ANTHROPIC_AGENT_VERSION` stand in for the lockfile, using values copied from it or from the server's startup output. They apply only if the lockfile is missing, and setting just some of them fails at boot.